A user whose NDA triage ends in "use our paper" has to fetch the company's form from their own CLM or document system, because the tool that did the triage writes no NDAs. Negotiating with the counterparty is likewise excluded; the job is limited to sorting agreements. Those boundaries are declared by nda-review, a skill in the commercial-legal plugin that Anthropic publishes in its claude-for-legal GitHub repository.